**Q: My plugin upload keeps getting rejected in Claude's Organization settings > Plugins & skills. What should I look at?**

For organization plugin marketplaces on Claude Team and Enterprise plans, three causes are common. The file may be larger than 200 MB, it may not be a valid ZIP file, or the marketplace may already hold its maximum of 1000 plugins. Check the file's size and format first, and remove unused plugins if the marketplace is full.

A fourth cause applies only when skill and plugin scanning is turned on: the plugin can be rejected because it was flagged for malicious content. In that case, read the reason given, fix the issue and upload the plugin again.